**Q: I teach, and my students asked how an AI could be biased at all. Is there a Claude Academy resource on that?**

There is one titled "Why does bias exist in AI models?". It explains what bias is, why it may occur, and what tactics you can use to spot bias in your AI conversations, so it speaks both to your students' question about causes and to the practical matter of noticing bias. It sits in the "Capabilities and limitations" part of Claude Academy's "How AI works" collection. The same part has companion resources on hallucination and sycophancy in AI models, each with its own tactics for everyday conversations.